Setting a timer that refetches a tool list in the background each time its cache entry expires is something MCP clients SHOULD NOT do. The 2026-07-28 Model Context Protocol specification expects a client to wait until the data is needed, test whether the stored copy is stale, and fetch only then. Polling is not forbidden outright, but a client that polls MUST use both jitter and backoff. The value being misread in the timer design is the freshness hint `ttlMs`.